**Decision guide: which Claude Platform administration API fits the job?**

Organization management on Claude Platform is spread over several related APIs. Match the task to the API as follows.

*You need to manage members, invites or keys.* Use the Admin API, the API for organization management. It can be called through the SDKs and through the CLI.

*You need to add, enumerate or retire workspaces.* Workspaces can be created, listed and archived via API. The members of a workspace can be managed via API as well.

*You need to know which rate limits apply.* Use the Rate Limits API. It has report endpoints at two levels, the organization and the workspace, and the reports accept filters.

*You need to administer service accounts or federation.* Use the WIF Admin API. It manages three kinds of object: service accounts, federation issuers and federation rules.

*You maintain a job that calls `usage_report` or `cost_report`.* These two endpoints are the legacy Usage & Cost Reports. They are curl-only, and the SDKs do not include them.

That last case matters when planning tooling. A team that handles members, invites and keys through an SDK cannot assume the same SDK will fetch the legacy reports. The Admin API's SDK and CLI support does not put `usage_report` or `cost_report` into the SDKs, so a script that needs those reports keeps a curl step for them.